Most projects lack a test suite written in a language other than the original or the target, so they need another way to compare old and new behavior. One example from Anthropic's July 2026 Claude Code migration guide is a parity harness of seven real-world scenarios, where every change in behavior counted as a bug; Mike Krieger built it for his Python-to-TypeScript port. The exception was Bun's Zig-to-Rust migration, where Jarred Sumner already had a large TypeScript test suite.